The Browser Toolset Quickstart in anthropics/claude-quickstarts needs a Chromium binary. It takes one from the `CHROME_PATH` environment variable, or finds `google-chrome` or `chromium` on the `PATH`. One build does not work: Ubuntu's snap-packaged Chromium cannot open a profile under `/tmp`. The README gives two ways around this, which are installing Google Chrome's `.deb` or pointing `CHROME_PATH` at a non-snap build.